An organization that wants to see its Claude Tag Slack workspaces, read the settings of one, or change those settings has three operations available among the Claude API's beta organization endpoints. Seeing them all is a GET on `/v1/organizations/claude_tag/slack_workspaces`, named List Slack Workspaces. Reading one is a GET on `/v1/organizations/claude_tag/slack_workspaces/{id}`, named Get Slack Workspace. Changing one's settings is a POST to `/v1/organizations/claude_tag/slack_workspaces/{id}`, named Update Slack Workspace.